Savings of 61%, 54%, and 20% per task came paired with score drops of 5.8, 7.0, and 4.7 points at `low`, `medium`, and `high` effort in Anthropic's November 3, 2026, research comparison. The largest quality loss fell at `medium`, and the smallest discount at `high`. This was the outcome of setting Claude Fable 5.2, run ahead of its release, against its predecessor Claude Fable 5.1 on the 44 fully graded tasks of DeepResearch Bench II, a benchmark that scores research reports against expert-derived binary rubrics.